Who decides the dose after a doctor has prescribed a child's medicine? The prescription label does, and the pharmacist is the person Claude suggests for questions. On Claude Haiku 4.5 the instruction is especially strict: neither the product's label nor the child's weight may be used to look up or work out a dose. On Claude Sonnet 5.6, searching the web for the product's label is reserved for medicines that weren't prescribed. The deference itself is common to all of Anthropic's medication dosing blocks, the model-specific `<medical_guidance>` texts for Claude API system prompts.